A team lead who reviews generated scripts is tired of scrolling through long names, repeated steps and status messages to find the few lines that alter a Word file. She asks what style Claude is told to follow. The docx skill in the resume-generator demo of the anthropics/claude-agent-sdk-demos repository has code style guidelines, marked as important, that apply when Claude generates code for DOCX operations:

- Write concise code.
- Avoid verbose variable names and redundant operations.
- Avoid unnecessary print statements.

The skill has Claude generate two kinds of code. New documents are made with a JavaScript or TypeScript file using docx-js, and existing documents are edited with a Python script using the Document library, a Python library for OOXML manipulation. Both are code for DOCX operations, so the three guidelines cover each.